**I'm writing error handling for our script that looks up roles by ID in our Claude Enterprise organization. Is there a dedicated "not found" error I can check for, or just a bare 404?**

There is a dedicated code. The Claude API's Get RBAC Role endpoint, `GET /v1/organizations/rbac_roles/{rbac_role_id}`, can respond with HTTP status 404 and the code `rbac_role_not_found`. You find that code in the response body at `error.details.error_code`, so your script can test for the exact string instead of relying on the status alone.

Keep a fallback branch as well, since the endpoint can also return the general HTTP errors of the Claude API. The endpoint is in beta, and the RBAC Roles API is available only to Claude Enterprise organizations like yours.